**What has to exist on disk for a small Claude Code mod**

A small Claude Code mod needs three things written down: a description of itself, a pointer to its code, and the code. The description is the manifest, saved as `.claude-plugin/plugin.json`. The pointer that names the entry point goes in `hooks/hooks.json`. The JavaScript goes in a file such as `hooks/register.js`. All three paths are relative to the mod's own directory, for example `gallery`, so the first step is creating that directory with `.claude-plugin` and `hooks` inside it.